**Q: We're planning to run the self-hosted Agent Proxy in front of our Claude Code runners. I assumed "self-hosted" meant nothing goes to Anthropic at all. Is that right?**

No. The self-hosted Agent Proxy, which is in public beta, serves the runners of a Claude Code self-hosted environment, and it still sends some data to Anthropic. The proxy itself needs to reach the Anthropic API as well as the hosts your sessions call.

What you can do is limit what Anthropic receives from it. There are three tools for that: redaction, request hooks, and secret references. Before you choose among them, look at what the proxy sends in the first place, which breaks down into data flow, request checks, API calls, and GitHub traffic.